Occasionally a marina's berth assignment agent stalls after the client reconnects. The developer fetches past events, then opens the live feed, and a request to check the tide table lands in the gap between those two steps.

A Claude Managed Agents stream carries only the events that occur after it opens. In a session created with async tools (`async_tools={"type": "enabled"}`), where the agent keeps issuing calls while others run, reverse the order in Python: open the stream, then list the session history inside the `with` block. Keep only the history events whose `processed_at` is set.

```python
with client.beta.sessions.events.stream(session.id) as stream:
    history = [e for e in client.beta.sessions.events.list(session.id) if e.processed_at]
    for event in itertools.chain(history, stream):
        if event.id in seen:
            continue
        seen.add(event.id)
        # act on the event
```

The `seen` set holds the IDs already handled. It stops a replayed event from starting the tide lookup a second time.